Before a weekend hackathon demo, a student wants a single sanity check of her houseplant-care chatbot built on Claude, and has no plans to touch the project afterward. Her friend, who runs a garden shop's advice bot all year, built a similar check and intends to keep using it.

Both used the claude-api skill's `/claude-api build-eval`, which closes by offering three ways to keep the eval (the inputs, runner and grader it built):

1. Commit the eval. This is the recommended option, and it leaves out the `traces/` transcripts.
2. Commit the eval and transcripts, adding `traces/`, which is worthwhile only if the transcripts are evidence wanted in the repo.
3. Don't commit, which suits a one-off eval that won't be rerun.

The student picks the third option, and the shop owner picks the first. The workflow then carries out whichever was chosen.